"Most intermittent failures resolve by the second retry" is the kind of comment that justifies a number in an Agent Skill script on Claude Platform. Along with "Three retries balances reliability versus speed", it explains the Python line `MAX_RETRIES = 3`. Likewise, "HTTP requests typically complete within 30 seconds" and "Longer timeout accounts for slow connections" explain `REQUEST_TIMEOUT = 30`. Constants whose reasons sit beside them in comments are described as self-documenting, in contrast to magic numbers, which carry no justification.